Strategic activities, relationship building and skill development were taking more of employees' time, in place of routine execution, as AI agents changed how teams work. Nine in 10 leaders reported such a shift in their teams. They were among the over 500 technical leaders surveyed by Anthropic and the research firm Material for the 2026 State of AI Agents Report.